Knitters using a pattern helper see two instruction steps marked whenever the answer refers to one, and the app throws an index error when the final step is cited. The loop runs from the first number through the second number inclusive.

The pattern steps are text blocks in the `content` array of a `search_result` block sent to the Claude Messages API. In a `search_result_location` citation, `start_block_index` is the 0-based position of the first cited block, and `end_block_index` is exclusive, always greater than `start_block_index`. Citing only the first block gives 0 and 1, which means one block. Python slicing follows the same convention:

```python
steps = ["Cast on 60 stitches.", "Knit 10 rows.", "Bind off."]
start_block_index, end_block_index = 0, 1
cited = steps[start_block_index:end_block_index]  # ["Cast on 60 stitches."]
```

A citation of the last step alone would carry 2 and 3, and the slice handles it correctly.